**"Send to widget" and typed text in Claude for Android**

"Send to widget" is an option in another app's share or text menu that passes text to a custom Claude for Android widget. Text can also be typed in a sheet that the Claude app shows. Only some widgets take text, up to 500 characters at a time. It can go to Claude, a connected app, or a site the user allowed, and the sheet says where. Sensitive information like passwords or verification codes should not be entered. Custom widgets are in beta on the Pro, Max, and Ultra plans.